An IT developer at a hospital supplier has a bot that compiles, starts, and then waits in silence. None of his event handlers run, and authentication times out despite a valid JWT.

The zoom-meeting-sdk-windows skill in the partner-built Zoom plugin ranks this, callbacks not firing, as the most critical Zoom Windows Meeting SDK issue from real debugging. It blames a missing Windows message loop, which by the skill's own figure accounts for 99% of issues. The SDK queues callback messages, and without `PeekMessage()` they are never retrieved or dispatched. This is the core of the skill's loop:

```cpp
MSG msg;
while (!g_exit) {
    while (PeekMessage(&msg, NULL, 0, 0, PM_REMOVE)) {
        if (msg.message == WM_QUIT) {
            g_exit = true;
            break;
        }
        TranslateMessage(&msg);
        DispatchMessage(&msg);
    }
    std::this_thread::sleep_for(std::chrono::milliseconds(100));
}
```

The skill's guide on the topic is `troubleshooting/windows-message-loop.md`.